# Decision guide: does project-artifact fit this project and setup?

project-artifact is a plugin in Anthropic's claude-plugins-official repository on GitHub. It generates a living status page and publishes it through Claude Code. Four questions settle whether it suits a given situation.

**Is the project too big for one update?** The plugin targets work with several workstreams tracked over time. Migrations, launches and research efforts are the examples its README gives.

**Does the session use a claude.ai login?** Publishing relies on Claude Code's built-in `Artifact` tool, which is present only with a claude.ai login. If the session runs on an API key, on Bedrock or on Vertex, the tool is missing and this requirement is not met. The plan also matters: according to the README, Claude Code Artifacts are in beta on Team and Enterprise plans.

**Are the workstreams pull requests?** For software projects organized that way, the page numbers the PR sequence so that the dependency order is obvious. It also pulls live PR, CI and review state through the `gh` command-line tool. The `gh` CLI is listed as an optional requirement, for PR-driven projects.

**Is the goal to run everything unattended?** Only part of the work can be automated. Headless runs, started with `claude -p`, do not have the Artifact tool. Automation can build and update pages, but the publish step has to take place in an interactive session.